**Checklist: what to recheck after a Slack channel is shared with another workspace**

Sharing a channel weakens what an earlier Claude Tag audit said about it. This checklist is for administrators who audit with the Claude Tag API, a beta that only Claude Enterprise organizations can use, and whose Slack Enterprise Grid has channels shared across workspaces.

1. **Reopen the access review.** A Claude Tag Bundle is a named set of access, such as connectors and repositories. Sharing a channel with another workspace changes which Bundles apply there, so a list of Bundles compiled before the share may no longer describe the channel.

2. **Stop treating the channel's API response as a description of behavior.** Reading a channel with `include_inherited` set to `true` normally returns the settings that apply in it. In a channel shared across Grid workspaces, Claude might use only the Slack defaults, whatever the API returns.

3. **Compare the Slack defaults with policy for this channel.** The Slack defaults are the organization-wide values set in claude.ai. Since they might be the only settings in use, ask whether they are acceptable for this channel without its own values or its workspace's.

4. **Look at the same channel under each workspace.** A response with `"enabled": false` doesn't establish that Claude is off. Claude can be on because it's turned on for the same channel under another workspace.

5. **Record that the channel is shared.** Anyone who reads the audit later needs that fact to interpret the row, both for settings and for access.

Items 2 and 4 describe possibilities: Claude might use only the defaults, and it can be on through another workspace. An audit entry should keep that wording instead of asserting either outcome from the API response alone.